**Request content a gateway guardrail may miss**

Images, PDFs, tool definitions and tool call inputs are among the parts of a request that the Claude apps gateway never tags, so an Amazon Bedrock guardrail can't be relied on to evaluate them. Messages outside the configured scope fall in the same group, as does the system prompt under any setting except `all_messages_and_system`. A developer intent on placing text in an untagged spot can do so under every value of `input_tagging`, the `guardrail` key available from Claude Code v2.1.316 on the gateway server.